**`AGENTS.md` in the Claude Desktop Code tab**

`AGENTS.md` is a file from which Claude can read project instructions in the Code tab of Claude Desktop. Support for it was added in v2.2553.13 (2026-09-21). Claude reads `AGENTS.md` in a folder that has no `CLAUDE.md`. At the time of that release, the support was not yet available in third-party deployments.